**Q: Last step of my first Claude tool script and I'm stuck. Printing `followup.content` gives me a list, and I only want the sentence Claude wrote. How do I pull it out?**

The `content` of a Messages API response is an array of blocks, and the sentence is inside the block whose `type` is `"text"`. With the Python SDK, find that block in the follow-up response (the one returned after your `tool_result` was sent) and read its `text` attribute:

```python
final_text = next(block for block in followup.content if block.type == "text")
print(final_text.text)
```

In Anthropic's calendar example on `claude-opus-5-6`, that follow-up has `stop_reason` set to `"end_turn"`, and the expected output is "I've scheduled your 30-minute sync with Alice and Bob for Monday, March 30 at 10am."